Two unfamiliar processes will soon run beside a timber yard's stock tools, and the operations lead wants each one labeled by maker and job before approving them. Their purpose is to let Claude call those private tools.

Together they form the stack of an MCP tunnel on Claude Platform (research preview), which connects a workspace to private Model Context Protocol (MCP) servers. Both run inside the yard's own network, though different companies make them.

| Component | Maker | Job |
| --- | --- | --- |
| cloudflared | Cloudflare (open source) | Opens outbound-only connections to the tunnel edge and carries encrypted traffic from Anthropic to the proxy |
| Proxy | Anthropic | Terminates inner TLS, verifies that upstream IPs are within an allowed range, and routes each request to the correct MCP server |

Inner TLS is the encryption from Anthropic's back end, so decryption happens at the proxy rather than in cloudflared.